**Giving a fallback attempt its own token limit**

A substitute model that handles a policy-declined Claude request can run with a different output limit from the original request. Without an override, or with `null`, it inherits the top-level limit. The same place also allows per-attempt `output_config`, `speed` and `thinking` settings next to the `model` name. In the beta Messages API, the override is the `max_tokens` field of an entry in the `fallbacks` array. Here the first entry overrides the limit and the second inherits 4096.

```json
{
  "max_tokens": 4096,
  "fallbacks": [
    {"model": "<model A>", "max_tokens": 1024},
    {"model": "<model B>", "max_tokens": null}
  ]
}
```